Reviewing his startup's Claude Console organization, a founder finds an API key that nobody remembers making. The team has no subscriptions and pays by API usage, and a new hire set up Claude in her editor the day before.

Her sign-in could explain it. In the Claude Code extension for VS Code, the **Anthropic Console** button on the sign-in screen uses a Claude Console account and pays for API usage, and Claude Code creates an API key in the Console organization at sign-in.

If the founder would prefer no new key, the sign-in screen may offer another button, **Anthropic Console (no API key)**. Anyone who sees it can pay for API usage without creating an API key. With either button, the person clicks it in the chat panel and completes the sign-in in the browser.